Before approving a request from the planning team, a systems administrator named Deepak checks whether the company's existing setup can support it. The planners want Claude Desktop to query their Denodo Virtual DataPort database, and Deepak needs to know what has to be in place on his side.

The Denodo MCP Connector, an extension in the Claude marketplace, works by connecting Claude Desktop to a running Denodo MCP Server. Its listing states the requirement directly: "Requires a Denodo MCP Server (v9, build 20260317 or later) running and accessible."

That gives Deepak three things to confirm. The Denodo MCP Server has to be v9 with a build of 20260317 or later, it has to be running, and it has to be accessible. An earlier build does not meet the stated requirement, and neither does a server that is installed but stopped.